**Can I fire off join and start at the same time in a Zoom Video SDK iOS app? I figured overlapping them is fine.**

That goes against the Zoom plugin's advice. The iOS design guidance in the video-sdk skill of this partner-built Claude plugin (GitHub repository anthropics/knowledge-work-plugins) says: "Keep join/start/leave actions explicit and serial." Serial means the actions run one after another, so a start action follows the join action and does not overlap with it, and the same holds for leave. Explicit means each of the three is a distinct, deliberate step in the app's code. The guidance applies to join, start and leave alike in an app built on the Zoom Video SDK for iOS.